**What "Bring what you can" moves**

"Bring what you can" is the option in a Claude Enterprise domain claim that carries existing data from a closing personal account into the organization's Enterprise workspace. It requires a seat in the organization, which the admin provides. Not everything transfers: custom skills, Claude Docs, Cowork tasks in the cloud, and connected apps are among the items left in the personal account. Claude shows a list of what will and won't move before the user confirms, and anything that won't move should be saved first. The option is unavailable if the organization has turned on HIPAA readiness or customer-managed encryption keys.